**If a custom tool call in Claude Managed Agents is denied, can I count on the TypeScript session tool runner skipping it regardless of which SDK release I have installed?**

Not regardless of release. The session tool runner is the beta helper behind `client.beta.sessions.events.toolRunner`, and its job is to run allowed custom tool calls and send their results. An older runner, however, can run a call that was denied. Use the latest version of the Anthropic TypeScript SDK, `@anthropic-ai/sdk`, whenever you rely on the runner, and check which version your project actually installs before depending on denials.

Upgrading doesn't change the division of work: confirmations for paused calls still come from your own event loop, since the runner doesn't send them.